**Q: Am I right that when a participant leaves a Zoom Video SDK web session, I should detach their video as well as remove their tile?**

Yes, that matches the example in the Zoom plugin for Claude. Its `user-removed` handler for the Zoom Video SDK for Web does two things for each departed participant: it removes that person's UI by user ID, and it cleans up their video by calling `stream.detachVideo`. The call is followed by an empty `.catch(() => {})`, which ignores any error from the detach. Because the payload is an array of participants, both steps run inside a loop:

```javascript
client.on('user-removed', (payload) => {
  payload.forEach(user => {
    console.log('Left:', user.displayName);
    removeParticipantUI(user.userId);
    stream.detachVideo(user.userId).catch(() => {});
  });
});
```